`remote_sessions_not_enabled` is a `403` code from the Claude Tag API (beta, Claude Enterprise only). Braces in its message mark the part that varies:

```text
adding {repositories, Plugins, credentials, or domains} through the Claude Tag API is not enabled for this organization
```

The organization isn't enabled to run Claude's sessions in the cloud. It therefore can't add repositories or plugins, and it can't add or update credentials or domain entries. Ask the Anthropic account team what the organization can change.